An ecology lecturer insists she has always used the web version of her research tool, because it opened in a browser tab. Her teaching assistant suggests looking at the bookmark's address before deciding.

For Claude Science, a browser window alone doesn't identify the version, and the on-screen name is the same in both. The address does identify it. One that points to her own computer and starts with `http://localhost` belongs to the old Claude Science desktop app, a separate app that has since closed. If the address is claude.ai, she is using the current Claude Science, which is part of Claude and adds scientific research tools to chats.

Her bookmark starts with `http://localhost`, so it is the old app. She can add a copy of that work to Claude at claude.ai/move-claude-science. On Team and Enterprise plans, an admin may need to allow this first.